**PeakVI is crawling on my data, and on a bigger sample it ran out of memory. Is it just that I have too many peaks?**

That matches the diagnosis in the troubleshooting table of the PeakVI reference, which belongs to the scvi-tools skill in Anthropic's bio-research plugin. Slow training is attributed to too many peaks, and the fix is to subset to the top 50k. A memory error is attributed to a large peak matrix, and the fix there is to use sparse format and reduce the number of peaks. To pick the 50,000 most accessible peaks, the same reference uses:

```python
peak_accessibility = np.array(adata.X.sum(axis=0)).flatten()
top_peaks = np.argsort(peak_accessibility)[-50000:]
adata = adata[:, top_peaks].copy()
```